A freelance copywriter named Elena is on a deadline and wonders whether she really needs to pick a folder before asking for on-brand ad copy. She wants to know what she loses by skipping it.

The warning in the `/brand-voice:enforce-voice` command, part of Tribe AI's Brand Voice plugin for Claude Cowork, names two losses: "Without one, I can't load saved guidelines from a previous session, and any guidelines generated in this conversation won't be saved for future sessions either."

It also gives her two ways forward. She can select a working folder and re-run the command. Or she can tell Claude that she wants to proceed anyway, in which case the guidelines will only be usable in that session. Claude waits for her to confirm before it continues.